**Q: What happens in an SDL2 renderer if the Zoom stream changes resolution partway through?**

The SDL2 example in the Zoom plugin's Video SDK Linux guide checks the dimensions on every frame. When no texture exists yet, it creates one. When the stream's width or height differs from the stored values, it destroys the old texture and creates a new one at the new size. The texture comes from `SDL_CreateTexture` with the pixel format `SDL_PIXELFORMAT_IYUV` and the access mode `SDL_TEXTUREACCESS_STREAMING`.

```cpp
if (!texture_ || width_ != width || height_ != height) {
    if (texture_) SDL_DestroyTexture(texture_);
    texture_ = SDL_CreateTexture(renderer_, SDL_PIXELFORMAT_IYUV,
                                SDL_TEXTUREACCESS_STREAMING, width, height);
    width_ = width;
    height_ = height;
}
```

The `width` and `height` values are read from the frame with `GetStreamWidth()` and `GetStreamHeight()`.